# Choosing Between "Ask every time" and "Always allow" for a Claude Saved Login

A saved login is a website username and password that Claude can use to sign in for you in its browser (beta, rolling out gradually on Pro, Max, and Ultra plans in the US). You set a permission mode for each login and can switch it later. These questions help you decide.

**Do you want to approve each sign-in?** Keep the default, "Ask every time." When Claude needs the login, a card shows the site and username. You check them, select "Allow once," and confirm with your passkey, or you choose "Enter manually" or "Deny." Scheduled tasks need your approval for every sign-in too.

**Are you comfortable letting Claude act without checking first?** Only then choose "Always allow." Claude can sign in and act on your behalf on that site without confirming with you. The permission covers that one site.

**How should the password be stored?** "Ask every time" encrypts it and locks it with your passkey. "Always allow" encrypts it with a key Anthropic holds.

**What if your passkey is lost?** Under "Ask every time," you must enter the password again. Under "Always allow," Claude can keep using the stored login.

**Do you use Claude Duet?** It draws on the same saved logins as Claude. With "Always allow," Claude Duet can sign in without asking once you have sent it a message, including in tasks it starts for you, although it may still request approval.

Neither mode hides the site or username from Anthropic. Neither forces a fresh prompt once a session exists either: after signing in, Claude can remain signed in without asking again.